Owen looks after the customer database for his family's catering business and wants to know which fields get filled in when a meeting is recorded for him.

The crm-autopilot skill in Anthropic's small-business plugin shows this in its log-call example, where Claude writes a HubSpot call activity on the deal. With the example's sample data, the four properties are:

- `hs_call_title`: Acme — technical deep dive (the meeting title)
- `hs_call_body`: "Meeting held; notes to be added."
- `hs_call_duration`: 30 min
- `hs_timestamp`: 10:00am today (the meeting time)

The body is a placeholder because that calendar event has no description. The activity is associated with the deal, Acme Q2 Expansion, and with two contacts: Sarah Lin, who already existed, and Ben Rivera, who was newly created. For Owen, this shows that one activity can be tied to several attendees, both existing and new.